The self-check in the Binder Gauntlet guide (anthropics/life-sciences) is step 5 of Route A, the route on a GPU machine the user controls. It takes about 5 minutes. When Claude says it has finished the miniprotein binder design run, the user pastes this prompt, which has Claude audit its three output files against what ran:

```
Before I read the panel: re-open designs.csv, report.md and dossier.md and check them against
what actually ran. For each design confirm the model file exists and the sequence in it matches
the row. List any number in report.md or dossier.md that you did not compute in this session,
and anything the dossier's "not checked" section is missing. Then tell me the three designs you
are least sure about and why.
```